**Q: Storage for Binder Gauntlet on Kubernetes: what kind and how big? We may only have ReadWriteOnce.**

ReadWriteOnce works, with one constraint. In Route B of Anthropic's Binder Gauntlet plugin, which runs binder design GPU steps as cluster jobs, every job mounts a single PersistentVolumeClaim at `/work`. If your cluster offers a ReadWriteMany storage class, use it, and pods may then land on any GPU node. Otherwise use ReadWriteOnce and pin every pod to one GPU node with a `kubernetes.io/hostname` selector, which the cluster README says is fine for a first run. As for size, tens of gigabytes is enough when the model weights are baked into the container image.